"Claude with Google Cloud's Vertex AI" is a course on Claude Academy. It is organized into eight modules, in this order: Accessing Claude with the API, Prompt evaluation, Prompt engineering techniques, Tool use with Claude, Retrieval Augmented Generation, Features of Claude, Model Context Protocol, and Agents and workflows. After the last module, the course closes with a final assessment.